Clicking "I agree" on a service's terms is a small mouse action, yet it requires affirmative consent, as do accepting cookies and finishing a financial transaction. When Claude is the one at the mouse and keyboard, a person should be asked to approve such steps, along with decisions that might have a meaningful real-world effect. This human confirmation is among the suggested precautions for the computer use tool on Claude Platform.